The ad-manager skill's ad copy reference, in Anthropic's Small Business plugin, lists four ad sizes worth having on hand, organized by placement. A square feed ad is 1080 x 1080. A portrait feed ad is 1080 x 1350. Stories, Reels and TikTok use 1080 x 1920. Right column and miscellaneous placements use 1200 x 628.